**`trusted_device_enrolled` (Claude Compliance API activity)**

`trusted_device_enrolled` is the activity type that `GET /v1/compliance/activities` uses when a device was enrolled as a trusted device for a user's account. A trusted device is one that can be used to confirm the user's identity for sensitive actions. The `TrustedDeviceEnrolled` object includes `trusted_device_id`, the identifier of the enrolled device (for example "tdev_..."), along with `enrollment_method` and `platform`, which describe how the user confirmed their identity and which kind of client sent the request.